**Running the Claude for Government Web import and a zip file import together**

The Claude for Government Web import and the export zip file import can both run on a new computer in Claude Desktop. If you clicked **Import as my own** for the zip file, a conversation that's in both imports appears once. The exception is a conversation you continued on the old computer. It can appear twice: once as it was in the web app, and once with your later messages.